**`fallbacks` as a list of models**

The `fallbacks` parameter of server-side fallback (beta, Claude Messages API) takes a list as an alternative to `"default"`. The list holds at most three model entries. After a refusal, the API works through them in order and stops when one answers. This Python SDK request tries `claude-opus-5` and then `claude-opus-4-8`:

```python
client = anthropic.Anthropic()

response = client.beta.messages.create(
    model="claude-opus-5-5",
    max_tokens=1024,
    fallbacks=[
        {"model": "claude-opus-5"},
        {"model": "claude-opus-4-8"},
    ],
    messages=[{"role": "user", "content": "How do I prevent buffer overflows in C?"}],
    betas=["server-side-fallback-2026-07-01"],
)
```